**Am I stuck with whatever my Claude model does with reasoning from earlier turns? I'd like to drop it on one model and hold on to it on another.**

You can change it with thinking block clearing, which overrides a model's default for previous thinking blocks in either direction.

The defaults differ by model on the Claude API. Claude Opus 4.5, for instance, keeps thinking blocks from previous assistant turns, and they count toward the context window as input tokens. Claude Haiku 4.5 has those blocks stripped automatically when you pass them back. Thinking block clearing lets you strip the blocks where the default is to keep them, or keep them where the default is to strip them.